# How to dictate a prompt with tap mode in the Claude Code CLI

Voice dictation in the Claude Code CLI transcribes your speech into the prompt input. It needs a Claude.ai account as your sign-in and a local microphone. Of its two modes, tap mode is the one that toggles recording with a single keypress: one tap starts it, you speak, and a second tap sends the prompt. Hold mode, the default, has a brief warmup and records only while the key is down. Tap mode has no warmup, and your finger can leave the key.

1. **Turn the mode on.** Run this command:

   ```
   /voice tap
   ```

2. **Make sure the prompt input is empty.** The first tap of `Space` begins a new recording only when there is nothing in the input. This rule is what lets you keep typing ordinary spaces while you compose a message by hand.

3. **Tap `Space` and speak.** The footer reads `● REC · tap to send` for as long as the recording runs.

4. **Tap `Space` a second time.** Recording stops and Claude Code inserts the transcript.

At the regular prompt, what follows the second tap depends on length. A transcript of three words or more is submitted for you. Anything shorter lands in the input and is not submitted, which keeps an accidental tap from sending a stray word to Claude. Saying "run the tests" therefore sends the prompt, while saying "continue" leaves that one word in the input. For Japanese transcripts, the threshold counts individual words too.